**A letter to the new operator of our Docker Compose stack**

Welcome aboard. You will be upgrading our self-hosted Claude Managed Agents deployment to 0.20.0, and these are the parts I'd want explained to me.

Begin by finding out whether we already have a backup key, the `age` key pair that protects the database dump. Generate one only if none exists:

```bash
age-keygen -o cma-backup.agekey
age-keygen -y cma-backup.agekey > cma-backup.agepub
```

Leave `cma-backup.agepub`, the public key, in the directory you are working in, where the backup command reads it. Put `cma-backup.agekey`, the private key, somewhere separate from the backups. If we lose that file, we can't restore.

With an error-free backup in hand, you switch stacks. `<new-directory>` means the full path of the `compose` directory inside the new archive. Run the first line from the old Compose directory:

```bash
ls "<new-directory>/.env" && docker compose down
cd "<new-directory>" && docker compose up --build -d
```

The first line checks that the new `.env` is in place and stops the old stack. The second builds and starts the new stack and waits until the server is healthy. Never append `-v` to `docker compose down`, because that option deletes the database.

That warning outlasts the upgrade. The old directory will look like a leftover, yet it controls the same stack as the new one, and `docker compose down -v` from either location destroys the database.

To finish, start a session and ask the agent to run a command. When the command runs, clients may send messages again, and you can complete whatever was postponed, such as replacing exposed secrets. When the release doesn't start or the command doesn't run, troubleshoot first, and roll back if you can't fix the cause.